**Two fields to set for a no-thinking Claude Sonnet 5.5 request**

Skipping up-front thinking on Claude Sonnet 5.5 depends on two Claude API fields. Effort has to stay at `high` or lower, and the thinking type has to be `between_tools`, because this model refuses `"disabled"`.

```json
{
  "thinking": {"type": "between_tools"},
  "output_config": {"effort": "high"}
}
```

With these settings, Claude Sonnet 5.5 replies without thinking first. Thinking blocks can still show up in the response: any short updates the model writes between tool calls are returned in that form.